Dropdown menus that reach past the edge of the viewport, menu text with too little room, and items that wrap when they shouldn't are the common failures of responsive navigation. Diagnosis begins before any fix is chosen, by opening browser responsive mode and pinning down the precise width where the navigation stops working. Both this starting point and the list of failures are given by Anthropic in the FAQ of "Build responsive web layouts", dated October 10, 2025.